**Q: Doesn't Anthropic's dcf-model skill shade cells with fill colors by default while it builds the spreadsheet?**

Its construction workflow says otherwise. The dcf-model skill in Anthropic's financial-services GitHub repository tells Claude to apply fill colors only if the user requests them or specific brand guidelines are provided. Two other instructions cover this stage of building a discounted cash flow (DCF) model. Claude builds the Excel model using openpyxl, a Python library, writing formulas rather than hardcoded values. Claude also follows the xlsx skill conventions for formula construction and formatting. The openpyxl route applies when generating a standalone .xlsx file; when running inside Excel as an Office Add-in, the skill says to use Office JS directly instead.